**Code review: a cleanup procedure for self-hosted Claude Managed Agents on Docker Compose**

Submitted draft:

```text
1. Delete finished sessions with the cURL sample (host https://api.anthropic.com).
2. Prune Docker volumes to win back disk space.
```

**Line 1, host.** Blocking. With `https://api.anthropic.com` left in the sample, the request sends our credential to Anthropic. Substitute `$ANTHROPIC_BASE_URL` so that the client points at our server.

**Line 1, immediate delete.** Blocking for sessions that use a memory store. Memory changes that the sandbox hasn't saved are unrecoverable after deletion, so it needs time. Expand the step:

```text
a. Wait until the session isn't `running` (the server can refuse to archive it otherwise).
b. Copy needed /workspace files (archiving removes the volume).
c. Archive the session.
d. Wait 2 minutes, then delete it.
```

**Line 2.** Blocking. Pruning can delete files that belong to live sessions. For a disk that is low but not yet full, use the cleanup command, run from the directory that holds `docker-compose.yml`:

```bash
docker compose exec sandbox cma-clean-workspaces now
```

It removes the volumes of archived sessions and of sessions past the idle limit, and their files are gone permanently. The procedure should state three prerequisites ahead of it: copy the files that we need from finished sessions and from those past the idle limit, archive the finished sessions from the API client, and export `COMPOSE_PROJECT_NAME` if the stack has a custom project name.

**Scope.** Add a line saying that a disk that is already full calls for the full-disk recovery steps instead.